**Bare tool names in `allowedTools` can hide calls from `canUseTool`**

An `allowedTools` entry that is nothing more than a tool name, `"Read"` for instance, lets a TypeScript Claude Agent SDK app approve calls without consulting its `canUseTool` callback. Taking such entries out sends calls needing approval back to the callback in `default` mode, provided no other allow rule matches. It also clears the `CLAUDE_SDK_CAN_USE_TOOL_SHADOWED` warning, which names each offending entry following the words `canUseTool will not be invoked for:`.